Daniel already has an admin key that his reporting scripts use to read audit data for his Claude Enterprise organization. He tries the same key to check a zipped plugin collection before it goes into claude.ai, and it doesn't give him access.

The cause is the key's scopes, the permissions attached to it. Validate Plugin Marketplace Archive (`POST /v1/organizations/plugin_marketplaces/validate_archive`) in the Plugins API accepts an Admin API key that carries either `read:plugins` or `write:plugins`. The scopes `read:org_audit` and `read:compliance_org_data` do not grant it, and Daniel's key has only those.

He needs an Admin API key with one of the two plugin scopes. `read:plugins` is enough on its own, even though the request is a `POST` that uploads a file.